**When the cloud environment's retention setting controls covered-model access**

For some setups, an organization with zero data retention (ZDR) enables retention in its own cloud environment to unlock covered models, the Mythos-class and other designated models whose prompts and outputs are kept for 30 days. The data that is retained does not leave the cloud provider's environment. This arrangement describes Cowork and Claude Code on Amazon Bedrock or Google Cloud's Agent Platform. Claude Code inherits the setting because it runs on the organization's cloud credentials.